**Q: My integration removes old Zoom Rooms locations. I assume I request a delete scope for that, the same way deleting a tag has one?**

No, deleting a location is not listed with a delete scope. In Zoom's granular OAuth scopes, as recorded in the Zoom plugin in Anthropic's knowledge-work-plugins repository, "Delete a location" uses the same write scope as "Add a location":

```
zoom_rooms:write:location:admin
zoom_rooms:write:location:master
```

Either variant is listed for both endpoints. Your comparison with tags is where the pattern differs: "Delete Tag" does have its own scope, `zoom_rooms:delete:tag:admin`, separate from the one for creating a tag. For Zoom Rooms locations, creation and removal share `zoom_rooms:write:location` with an `:admin` or `:master` suffix.